Data must not leak between organizations even though the server behind Claude's Microsoft 365 connector takes tokens from any Microsoft Entra ID tenant under the common tenant configuration. Three things prevent a leak. The design of Microsoft Graph's OAuth 2.0 implementation cryptographically blocks cross-tenant token access. Any Graph API token from the On-Behalf-Of (OBO) exchange is automatically scoped to one user and that user's tenant. The tenant ID that every user token carries, the `tid` claim, gets validated. Together these make up the connector's multi-tenant isolation.